**What do the numbers in a click refer to?**

A pair such as `[640, 360]` from Claude points at a pixel in the image your driver's `screenshot` method returned. When no pair arrives and the value is `None`, the click happens wherever the cursor already is. A modifier like `"shift"` may accompany the click. Your method has nothing to return; the result Claude reads is "Clicked." In the beta computer toolset of the Claude Python SDK, these values are `input.coordinate` and `input.text` of `left_click` (`self.display` is your own wrapper):

```python
def left_click(
    self, context: BetaToolsetCallContext, input: BetaComputerLeftClickInput
) -> None:
    # input.coordinate: [x, y] or None; input.text: modifier to hold
    self.display.click(input.coordinate, input.text)
```